Code execution and file creation, Claude's feature for running code and producing files in a sandbox, is under the full control of organization owners on Team and Enterprise plans. Owners can enable or disable it organization-wide, control network access settings, and configure domain whitelisting so that only specific approved domains are reachable. These controls are in Organization settings > Capabilities. If MCP (Model Context Protocol) integrations are enabled, network communication through them remains possible regardless of the network egress setting.